**Enable computer use (Claude Desktop setting)**

The **Enable computer use** toggle in the Claude Desktop app switches on computer use, the feature that lets Claude open apps and control the screen. It sits in **Settings > Capabilities**, under **Computer use**. Before turning it on, download or update Claude Desktop on macOS or Windows at claude.com/download and restart the app. Windows needs nothing further once the toggle is on, while macOS also requires two system permissions, Accessibility and Screen Recording. The Code tab offers the feature on Pro, Max, and Ultra plans and in public beta on Team and Enterprise, where an Owner must turn it on. Macs need macOS 14 or later.